Imitating the built-in search output is the wrong move when writing a client-side tool search for the Claude API. Responses from Anthropic's own tool search contain `tool_search_tool_result` blocks, but that is an internal server-side format. When Claude calls a developer's search tool, the application answers as it would for any tool call, and names the tools it found with `tool_reference` blocks: `{"type": "tool_result", "tool_use_id": "toolu_your_tool_id", "content": [{"type": "tool_reference", "tool_name": "discovered_tool_name"}]}`. The reply is a standard `tool_result`.